Claude Security, Anthropic's vulnerability scanning product, was refined over the two months before its public beta using lessons from production use across hundreds of enterprises. Anthropic reported three. Detection quality is paramount. Time from scan to fix is the metric that matters, and several teams went from scan to applied patch in a single sitting instead of days of back-and-forth between security and engineering teams. Finally, teams want ongoing coverage, not one-off audits.